**Cheat sheet for paging fields, please**

*New to the Claude Compliance API. Some responses give me `first_id` and `last_id`, others `next_page`. Which request parameter goes with which?*

There are two pagination styles, and the endpoint decides which one applies.

| Endpoints | Request parameter | Value copied from the previous response |
| --- | --- | --- |
| Activity Feed, chats, chat messages | `after_id` or `before_id` | `first_id` or `last_id` |
| Directory (such as users and groups), projects, sessions | `page` | `next_page` |

In both styles the value is an opaque string, meaning you pass it back unchanged without parsing or constructing it. A cursor or token that the endpoint cannot decode returns a 400 `invalid_request_error`.